Kiln temperatures at a pottery studio are served by a private Model Context Protocol (MCP) server, and the studio's developer wants a Python script to ask Claude about them. An MCP tunnel on Claude Platform (research preview) is already active for the studio's workspace.

From the Messages API, the route is the MCP connector, meaning the `mcp_servers` array plus a required beta header. That header can be `mcp-client-2026-11-21`, `mcp-client-2026-09-15` or `mcp-client-2025-11-20`. Only the `url` is specific to the tunnel.

```python
import anthropic

client = anthropic.Anthropic()

response = client.beta.messages.create(
    model="claude-opus-5-6",
    max_tokens=1000,
    messages=[{"role": "user", "content": "How hot is kiln two?"}],
    mcp_servers=[
        {
            "type": "url",
            "url": "https://kilns.YOUR_TUNNEL_DOMAIN_HERE/mcp",
            "name": "kilns",
        }
    ],
    tools=[{"type": "mcp_toolset", "mcp_server_name": "kilns"}],
    betas=["mcp-client-2025-11-20"],
)
```

The request must be made in the workspace where the tunnel was created. The tunnel does not authenticate to the kiln server, so any OAuth or bearer token is supplied separately.